A copy of one Plugin version's `.zip` archive, unchanged from the way it is stored, is available through a `GET` request to a path ending in `/content` in the beta organization Plugins API on the Claude platform. If the Plugin belongs to a member's personal plugin marketplace, the download can be recorded on the activity feed of the Compliance API. The endpoint behind this request is Download Plugin Version Archive:

```
GET /v1/organizations/plugins/{plugin_id}/versions/{version}/content
```